While cleaning up an inherited Ruby service that summarizes construction inspection reports, a new maintainer finds the string `files-api-2025-04-14` attached to requests that handle uploads to Claude. Nobody on the team recalls what it does or whether removing it is reasonable.

That string is the old beta header for the Claude Files API, the feature for uploading files and referring to them by ID. The Files API has since left beta, so the header is no longer needed. With the Anthropic Ruby SDK at version 1.64.0 or later, older code can be moved off `files-api-2025-04-14` and onto `client.files`, which takes no beta header:

```ruby
require "pathname"

file = client.files.upload(
  file: Anthropic::FilePart.new(Pathname("inspection.pdf"), content_type: "application/pdf")
)
```

The maintainer should confirm the SDK version before making the change.